An engineer at a structured finance firm is writing internal documentation and needs an exact inventory of what an agent can call once Trepp's connector for Claude is added. A general description will not do, because her colleagues look things up by name.

The TreppMCP listing on the Claude marketplace names 16 tools:

```
get_bonds
get_comparables
get_deal
get_entity
get_financials
get_leases
get_loans
get_proforma
get_property
get_usage_summary
get_articles
get_bond_pricing
get_portfolio
get_market_data
search_bonds
search_properties_loans
```

Fourteen of the names begin with `get_`, and the other two, `search_bonds` and `search_properties_loans`, begin with `search_`. The engineer can copy these into her documentation as written. Trepp says it is continuously extending TreppMCP, with new tools plugging into the same framework, so her inventory may need updating over time.